A developer at a curriculum nonprofit is reading through an open repository of teaching skills and wants to know where a science lesson's content is recorded, and whether those rules also control how the pages look. In the `k12-lesson-plan-creation` skill of Anthropic's anthropics/k12-teacher-skills repository, Step 5 (Output) of SKILL.md has Claude map science content into a material-source JSON file named `lesson.json`. The science reference file states the scope of that mapping directly: "Every path writes this into `lesson.json` (5a); otherwise it decides content and which page carries it, never layout." Whichever path the lesson takes, step 5a writes the mapping into the file. Beyond that, the mapping settles what content exists and which page shows it, and it does not govern layout.